**Getting one response per message**

An application that sends several messages to one open Claude Agent SDK session, using streaming input, may want each message answered in a response of its own. The way to get that is through timing: hold the next message back until Claude has finished the response in progress. The event to wait for is that response's result message, which has `type === "result"` in TypeScript and is a `ResultMessage` in Python.